**Our Agent Proxy is moving to a new hostname. I edited `PROXY_SAN` and reran the CA script, but it just exits. Why?**

The CA script that creates certificates for the self-hosted Agent Proxy (public beta, used with Claude Code self-hosted runners) won't overwrite existing ones. If `/etc/agent-proxy` already contains `interception-ca.pem` or `tls.crt`, it reports that the folder `already holds certificates` and stops. To change the listener certificate's address, or to renew that certificate, you replace the serving certificate authority (CA).

Other checks can stop the script too. It prints `Set PROXY_SAN first` when `PROXY_SAN`, the address that runners connect to, still holds the `<proxy-host>` placeholder. It also exits when another account owns or can write `/etc/agent-proxy`, printing `Another account owns or can write` followed by the path.